Two senior developers at Amara's company disagree about how their services should talk to each other, and as the architect she wants the choice written down with the reasoning attached. The `/architecture` command in Anthropic's knowledge-work engineering plugin (in the `anthropics/knowledge-work-plugins` repository) creates or evaluates architecture decisions. She poses the question after the command:

```
/architecture Should we use a message queue or direct API calls between services?
```

Claude returns a structured ADR, the format the command uses for recording an architecture decision. It contains an analysis of the options, the trade-offs between them, and a recommendation. Because the command evaluates decisions as well as creating them, Amara could also use it on a design that one of the two developers had already proposed.